**Any naming convention for Managed Agents custom tools once they cover several backends?**

Prefix each name with the resource it touches. In Claude Managed Agents (beta), if your custom tools reach across multiple services or resources, names like `db_query` for a database or `storage_read` for storage show where each tool belongs. This kind of namespacing keeps tool selection unambiguous as your library gets bigger. Choose prefixes of your own, though: a new custom tool name can't start with `mcp__` or `ant__`, and it can't match a built-in tool name such as `read`. Requests that violate the naming rule get a 400 error.